**Q: In the REST API prompt example from Anthropic's "Scaling agentic coding across your organization", Claude Code picks the framework and an ORM itself, doesn't it?**

It doesn't. The guide's well-structured prompt example for a user management API specifies the tech stack explicitly, and it rules out an ORM (object-relational mapper). The prompt states:

- Runtime: Node.js v18+ with Express.js framework
- Database: PostgreSQL with raw SQL queries (no ORM)
- Authentication: JWT tokens with refresh token support
- Validation: Input validation and sanitization
- Testing: Jest with supertest for API testing
- Security: Rate limiting, password hashing (bcrypt), CORS
- Documentation: OpenAPI/Swagger specification